Which events does a client create, and which does it only read? In Claude Managed Agents (beta), getting a session going and steering it along the way is the client's job, done with events in the `user.*` family. Appending system-level context is also the client's job, done with `system.message`. Reports on how far the agent has come and what state the session is in travel the other way, from session to client, as agent events, span events and session events.